Cash-flow-snapshot, a skill in Anthropic's Small Business plugin, tells Claude to measure PayPal settlement lag from real data. The lag is computed from actual date pairs in the PayPal transaction history:

```
transaction_date → completed_date
```

Claude is then to use the computed mean and standard deviation of that lag per customer or per transaction type, in place of one flat settlement assumption for all receipts.